**Q: I started a new job on Monday and cloned a codebase I've never seen. Honestly I don't even know which file to open first. How would I use Claude Code to get my bearings?**

Use two prompts in the same session, `/init` first and then a request for a tour:

```
> /init
> give me a tour of this codebase — where's the entry point, how is it structured, what should I read first
```

The `/init` command scans the project and writes `CLAUDE.md`, a file summarizing build commands, architecture and conventions. Your tour request then gets you a guided walkthrough of how the project is structured. The project context remains loaded until the session ends, so later questions in that session can draw on it.